After adding a line that says "suggest something under twenty dollars," the developer of a Python wine-pairing app finds that Claude's cellar lookup and its result are missing from the following request. The loop body had appended only the new hint.

The app uses the Claude SDK tool runner (beta), which normally records each tool-call turn itself. Calling `append_messages()` takes over message history for that iteration, and the runner then appends neither the assistant message nor the tool results from that turn. A valid conversation is now the developer's responsibility. For the turn to count, both pieces must be added by hand:

```python
for message in runner:
    if message.stop_reason != "tool_use":
        continue
    tool_response = runner.generate_tool_call_response()
    if tool_response is not None:
        runner.append_messages(
            message,
            tool_response,
            {"role": "user", "content": "Suggest something under twenty dollars."},
        )
```